`assume_role` with `session_name: email`, set on an Amazon Bedrock upstream of Claude apps gateway, attributes Bedrock spend to individual developers. It needs a gateway running Claude Code v2.1.281 or later. The AWS preparation is a second IAM role that holds the Bedrock permissions and trusts the gateway's principal, meaning the ECS task role or EKS IRSA role, plus a grant of `sts:AssumeRole` on that second role to the principal. The second role may belong to a different AWS account.